**Line-by-line reading: a cited summary of a product manual with the Claude Python SDK**

This script asks `claude-opus-5-6` to summarize a PDF stored on disk, with citations, which are references from the answer to exact passages of the document.

```python
import base64
import pathlib
import anthropic

client = anthropic.Anthropic()

pdf_base64 = base64.standard_b64encode(
    pathlib.Path("/path/to/document.pdf").read_bytes()
).decode()

response = client.messages.create(
    model="claude-opus-5-6",
    max_tokens=1024,
    messages=[
        {
            "role": "user",
            "content": [
                {
                    "type": "document",
                    "source": {
                        "type": "base64",
                        "media_type": "application/pdf",
                        "data": pdf_base64,
                    },
                    "title": "Espresso Machine Manual",
                    "context": "Second edition, covers the countertop model",
                    "citations": {"enabled": True},
                },
                {"type": "text", "text": "Summarize this document."},
            ],
        }
    ],
)
print(response)
```

**The encoding step.** `read_bytes()` loads the file, `base64.standard_b64encode` encodes it, and `.decode()` turns the result into the string that fills `data`.

**The call.** `client.messages.create` receives the model, `max_tokens=1024` and a single user message. That message's `content` list has two entries: first the `document` block, then a text block with the instruction.

**`title` and `context`.** The title names the document. The context adds information about it, here the edition, and Claude doesn't cite from that field. A fact that should be citable belongs in the `source` content instead.

**`citations`.** Setting `"enabled": True` inside the document block switches the feature on for this document.

**The response.** Each citation identifies its document through `document_index` and `document_title`, and it reproduces the supporting passage in `cited_text`. Those three fields are present in PDF citations (`page_location`) and in plain text citations (`char_location`) alike. The passage in `cited_text` is the exact cited wording, and its length isn't counted toward output tokens.